**Q: Where would I actually notice Claude Opus 5 beating Claude Opus 4.8? My benchmark is fifty small single-turn edits.**

That benchmark will probably understate the gap. Claude Opus 5 performs well on easier tasks such as single-turn edits, but the difference from prior models is smaller there. The model is built for complex agentic coding and enterprise work, and it has particular strengths in long-horizon agentic tasks, where it works through many steps toward a goal. In coding it is strongest on difficult jobs: multifile features, larger refactors, and end-to-end feature work. Add several tasks of that kind to your test set if you want a comparison that covers what Claude Opus 5 does best.